**Q: What makes the Claude SDK tool runner stop? I'd rather not have an agent keep calling tools longer than I intended.**

Three things can end the loop of the tool runner, the beta SDK helper that runs Claude's tool calls and feeds back the results. The natural ending comes when Claude replies with a message that contains no tool use. The second is `max_iterations`, an optional limit: if you set it, the runner stops on reaching it, and if you leave it out, that limit doesn't apply. The third is in your hands, since the runner is an iterable of Claude's messages and a `break` statement exits at whichever iteration you choose. Use `max_iterations` for a fixed ceiling and `break` when the decision depends on a message you've just read.